# Worked example: a Claude Enterprise group keeps reaching its spend limit

Dana is an Owner of a Claude Enterprise organization on usage-based billing. She wants to know who is reaching a spend limit and what those members are working on before she changes anything.

She starts on the Usage page in Organization settings. "Blocked by a spend limit" tells her who is blocked right now, who is near their limit, and how many member-days were lost this month. Time at limit is shown for all members and again for the top 10% by spend. These figures indicate where limits are doing their job and where the most engaged members may need more headroom. The finance group turns out to spend the most time at its limit.

Next she runs a smart report scoped to finance. Smart reports are written by Claude from a sample of a team's sessions and are off by default. This one lists the group's workstreams and output types, each with spend attached at list price. Dana reads it to understand the work. Smart reports aren't designed for evaluating individual performance or making employment decisions, and shouldn't be used that way.

Her third step is a survey, created in Analytics and answered inside Claude, asking the finance group what the work is worth to them. She now has the group's time at limit, the work behind it, and the members' view, side by side.

The amount itself is a trade-off. Kept low, the limit holds spend near plan but can pause people in the middle of work they depend on. Set higher, it keeps work moving but lets spend accumulate before she has examined its purpose. Dana picks the group's amount from her data, knowing usage can run slightly past a limit before it pauses.